**Example: planning a dark mode toggle with Claude Code**

Suppose an application needs a dark mode toggle and you want a plan first. From the root directory of the project, run `claude`. Your prompt should be descriptive: ask for dark mode across the whole app, a toggle switch in the header for moving between light and dark, and a good contrast color based on the existing light theme. Before writing it, keep pressing Shift + Tab until plan mode on shows in the status bar, which means Claude Code is in Plan Mode and will research the request without editing source files.